After locking down his cloud firewall, Viktor found that a Claude Code session on a runner VM could still resolve names through the provider's resolver.

A cloud's firewall can leave the cloud's own DNS resolver and metadata server open. For self-hosted runners running directly on VMs behind the self-hosted Agent Proxy (public beta), the runner egress rule is therefore applied on the VM too, using nftables. The rule allows the runner's user to reach only the proxy's address and port, with no DNS. It acts as a second layer behind a network firewall, or as the only layer when no network firewall exists.

Viktor also makes three other changes on the VM:

* He blocks the `smc` and `rxrpc` kernel modules.
* He turns off Multipath TCP.
* He turns off the kernel's own DNS lookups.